Unit tests for a museum's visitor guide are all green. The functions that look up exhibits, opening hours and tour seats return the right data whenever the test suite calls them directly. Nobody has yet checked what happens when Claude, through the Claude API, is the one choosing which function to call and filling in the arguments.

Those functions are tools, and testing tool interactions is one of Anthropic's tips for effective tool use: verify that Claude uses the tools correctly in various scenarios.

For the museum, that means writing a spread of visitor messages and inspecting the calls that result. Useful cases include a plain hours question, a request needing both an exhibit lookup and a tour booking, a tour that is full, a misspelled artist name, and a greeting that needs no tool. For each one, the developer confirms that the chosen tool and its inputs are right.